**Dispatching Claude's browser calls without a big switch statement**

*No tool runner in our stack. Am I supposed to write a switch that maps each action to `navigate`, `left_click` and so on, then format the results myself?*

You don't need the switch. The beta browser toolset in the Anthropic Python and TypeScript SDKs gives your driver (a subclass of `BetaAbstractBrowserToolset20260801`) a method that answers a member call: `tool_result` in Python, `toolResult` in TypeScript. Your code owns the conversation loop. It sends the driver in `tools`, reads the member calls from Claude's response, and hands each call to that method:

```python
result = browser.tool_result(call)  # browser: your driver; call: a tool_use block
```

Two duties stay with you. The browser use tool requires stopping at the first failed call in a turn, and `tool_result` doesn't catch `ToolsetUsageError`, so that exception reaches your code.